A per-session spending cap on a Claude Managed Agents deployment is measured at list price, ignoring any negotiated discount, which is why it fires at or before the actual charge. Each session the deployment creates gets the ceiling stamped onto it. The public beta Anthropic Terraform provider reports this maximum list cost as `budget.limit.max_list_cost` on the `anthropic_beta_deployment` data source; the read-only `budget` attribute is absent if no budget was set.

```hcl
output "max_list_cost" {
  value = data.anthropic_beta_deployment.example.budget.limit.max_list_cost
}
```